**The `/status` command in the Kemory Plugin**

`/status` is a command included in the Kemory Plugin, a Claude marketplace plugin for persistent cross-session memory. It checks whether Kemory is actually working. The check covers credentials, API reachability, and the settings for capture and for context injection. It is one of the plugin's two commands, the other being `/login`.

```
/status
```